No shadow database and no bulk copy of CRM data: that is Blackthorn's account of how data is handled when Claude works on a team's events. Each read or write uses standard Salesforce APIs and reaches the Blackthorn-managed objects already in use, and Salesforce remains the system of record. Blackthorn makes these statements about Blackthorn Forge MCP, its MCP server in the Claude marketplace.